**Q: Odd one. I typed `/new` in Claude Code and the menu highlighted `/clear` instead. Is that a bug?**

That's intended behavior. `/new` is an alias of `/clear`, meaning a second name for the same command. In Claude Code v2.1.236 or later, the `/` menu decides what to highlight by checking your letters against aliases as well as primary names, so a suggestion can light up even when its displayed name looks nothing like what you typed.

Keep in mind that `Enter` runs whichever suggestion is highlighted. With `/new` typed and `/clear` highlighted, pressing `Enter` runs `/clear`, so glance at the highlighted row first if you expected a different command.